**Error types, stop details and Bedrock API keys in PHP**

Authenticating to Bedrock with an API key became possible in the Anthropic PHP SDK on 2026-04-01. On that date the SDK also began exposing an error type through a new field on `APIStatusException`, and it added a structured `stop_details` value to message responses. All three changes belong to version 0.9.0 of `anthropic-sdk-php`.